**The SKILL.md body: level two of a Claude skill**

The `SKILL.md` body is the second level of progressive disclosure, the three-level loading system used by Claude skills. It contains the skill's full instructions and guidance. Unlike the YAML frontmatter, which is always present in Claude's system prompt, the body is loaded when Claude thinks the skill is relevant to the current task, as Anthropic's "Complete Guide to Building Skills for Claude" explains.